An input token limit, a maximum that an app enforces before sending a Claude API request, also caps what the input of one request can cost. Each model has a price for each million input tokens. With a limit of 200,000 tokens, the input of one request to Claude Opus 5.5 costs no more than about a fifth of that price. The cap applies to the input only. The app enforces it by checking `client.messages.count_tokens()` before sending.